Imagine a Claude API tool call that asks to write to `../notes.txt`. The value climbs out of the project, and an absolute path or a symlink could do the same, so Python code treats every model-supplied path as untrusted. With `ROOT = Path.cwd().resolve()` as the boundary, the code computes `target = (ROOT / args["path"]).resolve()`. An escaping target earns a `tool_result` with `is_error: True` and content such as "path escapes the project root". A safe target replaces the original argument, where `run_tool` is the application's own dispatcher:

```python
run_tool(block.name, {**args, "path": str(target)})
```

The test separating the two cases is `target.is_relative_to(ROOT)`.